Setting `isLocalDevMcpEnabled`, the "Allow local MCP servers" key, to `false` in a third-party deployment of Claude Desktop (Claude Desktop on 3P) stops plugins' bundles and local servers. In Code it also stops users' and projects' local servers. Hooks, language servers and org-plugins servers still run, and what the stopped servers would check may pass. A `false` set through MDM (device management) limits local `managedMcpServers` entries to the MDM profile's own. Claude Code managed settings usually win without `parentSettingsBehavior: merge`.